The Speko plugin in the Claude marketplace includes tools for access, named with the `agent_access` prefix. Its listing shows these two:

```
agent_access.overview
agent_access.oauth_grant.revoke
```

They appear in the same tool list as the plugin's `agents.` tools for voice agents. Users connect Speko to Claude by signing in once with OAuth, the sign-in method named in the second tool.